To see when an organization lost a compliance marker such as the HIPAA marker, check the Claude Compliance API activity feed. The API calls these markers taints, and the entry for a removal identifies the removed marker in its optional, nullable `taint` field. The activity type for the removal is `org_taint_removed`, which this request selects:

```
GET /v1/compliance/activities?activity_types[]=org_taint_removed
```